With forty minutes free between his shift and dinner, Tobias wants a fixed batch of bar practice questions, and he wants the results saved so that he has a record of how the session went.

In the law-student plugin from Anthropic's claude-for-legal repository, the `bar-prep-questions` skill is invoked as `/law-student:bar-prep-questions`. Its argument is either a subject or one of three options: `--mbe`, `--essay` or `--session <n>`. The last one fits Tobias's evening:

```
/law-student:bar-prep-questions --session 10
```

The `--session <n>` option runs a focused session of N questions, ten in this case, and writes the results to the file `study-plan.yaml` under `session_history`. On a night when he wants a particular question format instead, he can pass `--mbe` or `--essay`, or he can name a subject.